Lab-automation developers at a biotech company treat one validation warning as an oracle: if it appears, the plugin is doomed, and if it is absent, the scan is certain to pass. Their release gate encodes both beliefs.

The warning is `marketplace_sync_plugin_not_scannable`, returned by marketplace validation in the Claude Enterprise Plugins API, and it supports neither belief. Validation runs no content scan. The code is its estimate that the plugin's files are too repetitive for the scan to handle.

Seeing it says nothing about whether scanning is on, because organizations that do not scan plugins receive it too. Like any warning, it does not turn `valid` to `false`. Not seeing it is no guarantee either: a scan can end `errored` without it. The gate should use the warning as a prompt to look for a repetitive file, often a log or data file, to remove or shorten.